**Handling a Skills job that is too large for one request**

A large operation run through Claude's Skills feature can be divided into smaller chunks, or it can rely on progressive disclosure, where a skill loads in stages so that fewer tokens are used. Either approach is what the Claude Skills Cookbook in the anthropics/claude-cookbooks repository advises for one of the common issues it lists, the token limit error that reads `Error: Request exceeds token limit`.